**Q: `/desktop` in Claude Code won't launch the desktop app. Fix? And where's the full error?**

For `Couldn't open Claude Desktop`, start Claude Desktop by hand first, then repeat `/desktop` in your session or `claude --desktop` in your shell.

On macOS or Windows, you can read the failed command's complete error output by retrying with debug logging enabled and checking the debug log afterwards. Inside a session:

```text
/debug
/desktop
```

From the shell, with your own file path filled in:

```bash
claude --desktop --debug-file <path>
```